**A run's cost report doesn't reconcile**

A report that prices a workflow run in Claude Managed Agents (beta) by summing one figure per thread won't give a complete amount. Part of the gap is session runtime, which the per-thread sum never includes. Rounding matters as well, because it is applied to every thread separately. Both caveats belong to totals built from the threads' `list_cost` field.